`/draft-offer`, the offer-letter skill in Anthropic's HR plugin, adds two instructions for Claude when an ATS (applicant tracking system) connector is available. The placeholder for that connector is `~~ATS`. Once it is connected, Claude is directed to pull the candidate's details from their application and to update the offer status in the pipeline. Neither instruction applies unless the ATS is connected.